**Wouldn't it be tidier for Claude to list my unread messages per app, with Slack first, then Teams, then email?**

A per-app list splits up conversations that belong together. One discussion often runs across a Slack thread, a Teams ping and an email, and sorted by app it shows up in three places. The suggested prompt for the Claude Cowork message sweep therefore includes this line:

```
Group everything by topic, not by app.
```

That instruction has Claude collapse the three pieces into a single item. You then write one reply for the topic instead of answering the same thing three times in three different tools.